Picture a nightly CI job that runs `ant apply` from the Anthropic CLI to sync agent definitions with the Claude API. Nobody is present to complete a browser sign-in, and the interactive `ant auth login` flow isn't designed for that setting anyway, being meant for development work on a personal machine. The same reasoning holds for a long-running server or a container. For all of these non-interactive workloads, the recommended way to authenticate is Workload Identity Federation.